**What kind of command belongs in `awsAuthRefresh`**

`awsAuthRefresh`, a Claude Code setting for refreshing expired AWS credentials on Amazon Bedrock, is intended for a command that modifies the `.aws` directory. A browser-based SSO sign-in is a typical case. During an interactive session, Claude Code shows you what the command prints, for example a URL or a code. The interaction is one-way: you can read that output, but you can't type input to the command.